**Our plan is to self-host the environment our agent runs in and have it remember project conventions between sessions. We haven't picked a platform. Which ones rule that combination out?**

Two of them. Cross-session memory in Claude Managed Agents comes from memory stores, a beta feature, and these platforms restrict it for sessions on self-hosted environments:

* **Claude Platform on AWS:** a session on a self-hosted environment can't attach a memory store.
* **Claude Models on Google Cloud (Anthropic managed):** memory stores aren't supported for sessions on self-hosted environments.

Both platforms do offer memory stores in beta for all supported models, using the `agent-memory-2026-07-22` header on memory store calls. The restriction is specific to self-hosted sessions. Memory stores are also available in beta on the Claude API and Amazon Bedrock.